Suppose a workload has an identity as a service application in Okta and needs to call the Claude API. That existing identity can be used for authentication, because Anthropic supports federating Okta service application identities. The feature to set up is Workload Identity Federation, or WIF, in which a workload presents a short-lived token from the identity provider that its team already uses, here Okta.